Anthropic's 2026 Agentic Coding Trends Report places extending agentic coding beyond engineering third on its list of four priorities for 2026. Agentic coding means working through AI agents that write code, and the report wants organizations to take it outside their engineering teams. The aim it gives is to empower domain experts across departments, and it treats this as an area needing immediate attention.